A customer support widget backed by C# wraps every Claude call in a catch-all handler and searches the error text to guess what went wrong. The team wants to show one notice when requests are being throttled and a different one when the failure is on the server side.

The Anthropic C# SDK supplies typed exceptions for the Claude API in the `Anthropic.Exceptions` namespace, including `AnthropicApiException`, `AnthropicRateLimitException` and `Anthropic5xxException`. Catching by type replaces the string matching:

```csharp
using Anthropic.Exceptions;

try
{
    // call through client.Messages.*
}
catch (AnthropicRateLimitException)
{
    // show the "busy, try shortly" notice
}
catch (Anthropic5xxException)
{
    // show the "service problem" notice
}
```

These three names are examples, and the namespace contains further exception types. Any file that catches them by their short names needs `using Anthropic.Exceptions;`.